The LogRocket plugin connects Claude Code to LogRocket's session replays, metrics, issues and user behavior data. Its marketplace listing adds that this data need not be used alone. Users can combine LogRocket data with their backend observability tools, and the listing describes the result as comprehensive end-to-end debugging.